**Briefing: Anthropic's PE Partner program**

Anthropic runs a partnership program for private equity firms called the PE Partner program. "PE" stands for private equity. A private equity firm invests in companies, and the companies it holds are known as its portfolio companies, or collectively as its portfolio.

**Purpose.** Through the program, Anthropic partners with private equity firms to drive the adoption and success of Claude, Anthropic's AI, in their portfolios. In Anthropic's words, "We partner with private equity firms to drive Claude adoption and success in their portfolios." The stated aim has two parts, adoption and success, and both apply to the portfolio companies.

**Parties.** Three parties appear in this arrangement. Anthropic offers Claude. The private equity firm is the partner. The portfolio companies are the businesses where Claude is meant to be adopted.

**Audience.** Anthropic addresses its invitation to firms that fit two descriptions together: the firm is actively investing in AI-powered value creation, and it wants to empower its portfolio companies with Claude.

**Contact.** The program is presented on a contact-sales page at claude.com/contact-sales/pe-partner, where Anthropic invites firms that match this description to get in touch.